Suppose an application should let Claude look up current conditions in San Francisco, CA, with a choice of temperature scale. In the Claude API, this capability is described as a JSON tool definition. The place is mandatory, so it appears in `required`, while the scale is optional and restricted to two values. The result is a tool named `get_weather`:

```json
{"name": "get_weather",
 "description": "Get current weather for a location",
 "input_schema": {
   "type": "object",
   "properties": {
     "location": {"type": "string", "description": "City and state, e.g., San Francisco, CA"},
     "unit": {"type": "string", "enum": ["celsius", "fahrenheit"], "description": "Temperature unit"}
   },
   "required": ["location"]
 }}
```